**Q: Surely an earlier model like `claude-opus-4-6` has had time to graduate. Are dynamic workflows stable there?**

They aren't. Dynamic workflows, the Claude Managed Agents feature that lets an agent write a program to run many agents and start runs of that program, are in beta on every model. `claude-opus-4-6` has the same beta status as `claude-opus-5-6`, `claude-sonnet-5-6` or `claude-haiku-5-5`. Changing platforms makes no difference either, since the status is beta on the Claude API, on Claude Platform on AWS, and on Claude Models on Google Cloud (Anthropic managed). With no model or platform out of beta, plan on sending the `managed-agents-2026-04-01` beta header.